To work out which repetitive jobs are worth automating with AI, a small business owner can follow a three-step sequence: list the repetitive tasks, sort them by how appropriate AI is for each, and then pick one as the top priority. Claude Academy sets out this audit, categorize and prioritize sequence in the course AI Fluency for Small Businesses, where it forms the exercise named "Mapping automation opportunities".